# How to work through the cloud, runner and provider changes in Claude Code 2.1.309 and 2.1.310

This checklist is for administrators who manage Claude Code, Anthropic's agentic coding tool, for a team.

1. **Set access by role.** Version 2.1.310 added Claude Code cloud sessions and Remote Control permissions to Enterprise custom roles. Owners can control access to each of the two features by role.

2. **Read the confirmation before enabling a feature.** Turning on Cloud sessions or Remote Control in admin settings was changed in 2.1.310 to ask for confirmation and to list the custom roles that have that permission.

3. **Configure the cloud environment.** The 2.1.310 environment dialog opens network access, setup script and environment variables from rows. It had listed every editor at once. To load the setup script from a file, use the Choose file button added in that release.

4. **Watch the script run.** The session start checklist shows the setup script's output in a scrolling box, another 2.1.310 improvement.

5. **Tell users on other providers about monitors.** The Monitor tool and plugin monitors arrived in 2.1.310 on Bedrock, Vertex, and Foundry, and for setups where telemetry or nonessential traffic is disabled. Long foreground sleeps became blocked there too.

6. **Know what a runner move looks like.** If you operate self-hosted runners, 2.1.309 improved sessions that move to a new runner: the tool call that was interrupted is visible to Claude and is marked as outcome unknown.